`adapt-prior-model.md` is a reference file of the `design-space-explore` skill in the Claude for Manufacturing plugin. It defines a single mechanism: open a CAD model that already exists, change some of its driving parameters (the ones that control geometry), and keep the result in a new document, never writing to the starting model. Two skills call it. `design-space-explore` uses it at step 4, once per variant, from the engineer's base model, with parameters and values taken from the variant plan. `rfq-to-quote` uses it at step 7, path B, once per quote line.